Hoping to trim spending, the maintainer of a newsletter-writing app changes one line of config: the model that gives planning guidance becomes `claude-sonnet-4-6`, while `claude-sonnet-5` keeps writing the issues. Requests immediately fail with `400 invalid_request_error`.

The app uses the Claude API's advisor tool (beta), and the change broke its pairing rule. The advisor, named inside the tool definition, must be at least as capable as the executor, the request's top-level `model`. An invalid pairing returns that 400 error.

For a `claude-sonnet-5` executor, `claude-sonnet-4-6` is not a valid advisor. Valid choices include `claude-opus-5-5`, `claude-opus-5`, `claude-opus-4-8`, `claude-opus-4-7`, `claude-sonnet-5-5` and `claude-sonnet-5` itself. This configuration is accepted:

```json
{
  "model": "claude-sonnet-5",
  "tools": [
    {"type": "advisor_20260301", "name": "advisor", "model": "claude-sonnet-5-5"}
  ]
}
```